**Windsor.ai for Paid Media: an overview**

Windsor.ai for Paid Media is a plugin in the Claude marketplace. Its purpose is to let a person create ad campaigns, change them and report on them from Claude, with the work passing through Windsor.ai, the company that makes the plugin. Seven advertising platforms are covered: Google Ads, Meta Ads (Facebook and Instagram), TikTok Ads, LinkedIn Ads, Microsoft Ads (Bing), Amazon Ads and ChatGPT Ads.

The marketplace files the plugin under two categories, Marketing and APIs. Its developer tier is Verified. That tier is a statement about who publishes a plugin: Verified plugins come from developers whose identity Anthropic has verified.

One connector ships with the plugin. It is named Windsor Paid Media, and it connects to mcp.windsor.ai.

Alongside the connector, the plugin includes skills that each handle one advertising platform, analyzing and managing its ads through Windsor.ai. The `amazon-ads` skill deals with Amazon's Sponsored Products, Sponsored Brands and Sponsored Display. The `chatgpt-ads` skill deals with ChatGPT Ads, which are also called OpenAI Ads. Meta Ads, meaning ad placements on Facebook and Instagram, belong to `facebook-ads`. The skills `google-ads` and `linkedin-ads` carry the names of their platforms, and `microsoft-ads` covers Microsoft Advertising, also known as Bing Ads. Each skill's description says to use it when the user asks about ad performance on that platform. For `linkedin-ads`, for example, the description names spend, impressions, clicks, CTR, CPC, conversions and leads.